Config directories left under `<base-dir>/_sessions/` after sessions finish are expected on a Claude Code self-hosted runner (Team and Enterprise public beta) that was launched without `--remove-session-state`. Each session gets its own directory, so changes made there don't reach other sessions. The starting contents come from the snapshot of the host's config taken when the runner started, written out as the session begins. A wrapper script finds the directory for its session through `CLAUDE_CONFIG_DIR`.